# A Welcome Letter to a New Engineer on a Claude API Team

Welcome aboard. One thing surprises people in their first months with the Claude API: the model ID written in our code has a limited life. Anthropic launches safer and more capable Claude models and regularly retires older ones, at present so that there is capacity for the new releases. Part of our job is therefore the occasional update that keeps the product working.

You will hear four status words in planning meetings. *Active* means Anthropic fully supports the model and recommends it, and that is where we want every workload. *Legacy* means the model has stopped receiving updates, and deprecation is possible later, though not certain. *Deprecated* means the model still responds, but Anthropic no longer recommends it, has named a replacement, and assigns it a retirement date. Expect a deprecated model to be less dependable than an active one, so treat that label as a reason to start moving. *Retired* means the model is gone and calls to it fail.

How do we find out that a change is coming? For workloads on the Claude API itself, Anthropic sends an email to customers who have active deployments of the model that is being retired. Do not count on that email for anything we run through a cloud platform. That caution applies even when Anthropic operates the platform, as it does with Claude Platform on AWS and Microsoft Foundry. For those deployments, look up the retirement dates that apply to the platform yourself.

In your first week, please write down the status of each Claude model our services call, and bring the list to Thursday's planning meeting.